**When the user decides whether a connector tool prompts**

Suppose a connector's server gains a new tool after an administrator added that connector in Claude for Government. The organization has no rule for it, so whether Claude asks before using it depends on the user's own choices, and the connector's widgets may call it with no prompt at all. The same handling applies to a tool bearing the **Widget tool** badge while switched on. Such tools count as not listed in the connector's **Tool policy**.